A warehouse planner asks Claude for a clickable shift board that he can keep on his laptop and reopen each morning. Claude cannot build it, and an older board of his now shows only as a preview.

What he wants is a live artifact, an interactive page. In Claude Desktop on 3P (the third-party deployment), the boolean managed-configuration key `liveArtifactsEnabled`, shown as "Allow Live Artifacts" and available since version 18.57950.0, lets Claude save these pages on users' computers. It covers live artifacts made in chats, in tasks, and in Code sessions. While it is off, Claude cannot make or change one, and users see only a saved preview of each page, if one exists.

His administrator sets `liveArtifactsEnabled` to `true`. Changing `artifactsEnabled` would not help, since that key does not govern live artifacts.